A data engineer discovers that his pipeline's minted tokens belong to an old shared account. He wants to point the pipeline at a new one and see proof of the switch.

That choice lives in the `target` of a federation rule, the rule that binds an external OIDC identity to Anthropic and mints an OAuth access token for its target. The Claude API's beta Update Federation Rule endpoint, `POST /v1/organizations/federation_rules/{federation_rule_id}`, returns it with three fields:

```json
"target": {
  "service_account_id": "svac_01SDCCSbTxrXDpWc1phhtcfK",
  "type": "service_account",
  "service_account_name": "service_account_name"
}
```

`type` is `"service_account"`, currently the only kind of target. The example `service_account_id` carries the `svac_` prefix, and `service_account_name` gives the account's name. Setting `target` replaces the entire object, and a service account that does not exist in the organization is rejected with 400. He needs an OAuth access token with the `org:admin` scope, since Admin API keys are refused.